Safety Notices, the messages that Anthropic sends about Safety Cases or an organization, aren't a dependable reminder of open cases. In the Safety Cases API, a beta part of the Compliance API, a Safety Case that has no file in your Case bucket gets no automatic reminder. The Case bucket is the bucket in your own cloud account where Anthropic can write Safety Cases as files. Track open cases by polling for Safety Cases directly.